**Q: After years of writing code by hand, I suspect my job is becoming more about judging what the AI produces. Does Anthropic see it that way?**

It does. Anthropic's 2026 Agentic Coding Trends Report argues that the human role remains central even as AI capabilities expand, and it describes a shift from writing code to reviewing, directing and validating AI-generated code. To illustrate the point, the report quotes one of Anthropic's own engineers: "I'm primarily using AI in cases where I know what the answer should be or should look like. I developed that ability by doing software engineering 'the hard way.'"